Relocating calls is only the fourth of six jobs, and two more follow it. After the calls have moved, API keys owned by other organizations have to be removed from each location that was searched, and a repeat search must show that none of those keys and none of the listed calls remain. Three jobs come before the move: finding keys and the code that uses them, checking each key's owning organization, and listing the calls to move. Together they make up the migration of Claude API calls out of `limited` sandboxes in Claude Managed Agents (beta).